An airline's developer is planning a rollout of a baggage-policy chatbot and wants to know for which markets Anthropic publishes language figures for Claude.

Anthropic reports scores on Global-MMLU, the 42-language extension of the MMLU test set, each given as a percentage of the model's English score. The table has four models: Claude Fable 5.2, Claude Opus 5.6, Claude Sonnet 5.6 and Claude Haiku 5.5. Besides English, it lists 14 languages: Spanish, Portuguese (Brazil), Italian, French, Indonesian, German, Arabic, Chinese (Simplified), Korean, Japanese, Hindi, Bengali, Swahili and Yoruba.

For routes to São Paulo, Jakarta or Seoul, he can look up a published score. For a Polish or Vietnamese market there is no row. Claude is capable in many languages outside the table, so he should test those languages himself.